Ask Claude, the question panel in the Claude for Government admin portal, draws its answers from two places: Anthropic's documentation and the deployment's own data. Some of that data accompanies every question from every administrator. Claude is given the administrator's role, the name of the organization that is open in the portal, and that organization's saved settings.